**Status fields in a beta Messages API response**

A call to `POST /v1/messages` in the beta Messages API returns a `BetaMessage`. Alongside the generated `content`, the object has several fields that describe how the request was handled.

The simplest is `role`, the conversational role of the generated message. Its value never varies: it is `"assistant"` on every response. The field `stop_details` carries structured information about why the model's output stopped. It supplements `stop_reason`, and it is `null` whenever that stop reason has no additional detail to report.

The `context_management` field, which can itself be `null`, describes the context management strategies applied during the request. Its `applied_edits` array lists the edits that were applied, and each entry identifies itself with one of two `type` values:

| `type` | Counters in the entry |
|---|---|
| `clear_tool_uses_20250919` | `cleared_input_tokens`, `cleared_tool_uses` |
| `clear_thinking_20251015` | `cleared_input_tokens`, `cleared_thinking_turns` |

This excerpt, with illustrative numbers and other fields left out, shows one edit that removed four tool uses:

```json
{
  "role": "assistant",
  "stop_details": null,
  "context_management": {
    "applied_edits": [
      {
        "type": "clear_tool_uses_20250919",
        "cleared_input_tokens": 5200,
        "cleared_tool_uses": 4
      }
    ]
  },
  "diagnostics": null
}
```

Here `cleared_input_tokens` gives the input tokens that the edit cleared, and `cleared_tool_uses` gives the number of tool uses. A thinking edit reports the number of thinking turns it cleared in `cleared_thinking_turns`.

The last field in the excerpt, `diagnostics`, holds request-level diagnostics. Two situations produce the `null` shown above: the request never supplied `diagnostics`, or it supplied them and the API detected no prompt-cache divergence. The response value alone doesn't tell these apart, so the caller has to know what it sent.